The address fde.digitaloperationsinstitute.com is where the FDE App plugin connects. That connection is made through a connector bundled with the plugin, which the Claude marketplace listing spells "Fde App". FDE App itself is described in its listing as a Forward Deployed Engineer that maps how a company runs and plans improvements.